# Glossary of Claude API OpenTelemetry terms

**Span.** The record that the Claude API can emit for each model request and for each tool use that it runs. Spans cover Messages API requests and Managed Agents sessions, and you can inspect them in your observability platform with no edits to application code.

**Destination.** The configuration that an organization adds in order to receive spans. It names the observability platform's OTLP endpoint and describes how the API authenticates there, so you need credentials for that endpoint, such as an API key, to create one.

**Request headers.** Headers that the API includes in every request to the destination. The platform's API key header is a typical entry. Credentials go in header values and nowhere else, and the Claude Console stops displaying those values once the destination is saved.

**Span content.** A choice in the destination's **Traces** section between two modes, **Metadata only** and **Full content**.

**Workspaces.** The setting that decides whose spans the destination gets. Its options are **All**, **Selected**, and **All except**.

**Maximum content size in MB.** An optional ceiling on the content that the API puts in each span. It appears under **Advanced** in the **Traces** section when **Span content** is **Full content**. The Console proposes a value according to the **Provider** (the observability platform) that you select, and you adjust it to match what your platform accepts. An empty field means that the API sends as much as it allows.